**How to clear a Claude API feature for PHI before enabling it**

This procedure is for organizations that send protected health information (PHI) to the Claude API under a Business Associate Agreement (BAA). The signed BAA is the official source of truth for which features are covered.

1. **Read the HIPAA column.** In the feature eligibility tables, ignore the zero data retention (ZDR) column for this purpose. If HIPAA readiness is enabled and the HIPAA value is "No", the feature isn't eligible and PHI stays out of it.
2. **Open the HIPAA Implementation Guide** at trust.anthropic.com/resources. The tables alone aren't enough to establish what the BAA covers.
3. **Compare both with the BAA**, and review the PHI handling guidelines for features that restrict where PHI can appear.
4. **Leave test calls out of the evidence.** A ZDR arrangement doesn't block a feature that the BAA leaves uncovered, so a normal response says nothing about coverage.

Applied to the web fetch tool, step 1 already ends the review: it reads "Yes" for ZDR but "No" for HIPAA, and the guide lists it as not covered.

A HIPAA-enabled organization may see a refusal like this one:

```json
{
  "type": "error",
  "error": {
    "type": "invalid_request_error",
    "message": "The requested features are not available for HIPAA-configured organizations: code_execution."
  }
}
```

This `400` error names the refused features, so remove them and retry. It is no safety net, though. Unless the Details column says otherwise, don't depend on the API to block a feature marked "No". Workloads that need those features and don't require HIPAA readiness belong in a separate organization.